**SSH, SFTP and HTTPS servers used from Cowork**

SSH, SFTP and HTTPS servers that a Cowork task connects to should be checked, and updated if they support only finite field Diffie-Hellman key exchange or DSA keys. Starting January 4, 2027, Cowork shell commands might not connect to servers limited to those methods. Repositories on Azure DevOps or AWS CodeCommit are handled differently: use `https://` URLs in tasks instead of SSH remotes. When the update involves an SSH server, run `sshd -t` before restarting it.